A single sign is enough to mark a law student's question as a real matter rather than a study hypothetical. A deadline counted in days qualifies, as does a specific dollar amount, or a name, address or date that is real. So does phrasing along the lines of "I got a ticket/letter/notice" or "my landlord/boss/parent/friend". This list of triggers belongs to the real-matter check of `/law-student:cold-call-prep`, a skill in the Law Student plugin that Anthropic publishes in anthropics/claude-for-legal on GitHub.